**Evidence of approval in a Managed Agents event history**

Treating a tool result as evidence that a person said yes is unsafe in Claude Managed Agents sessions created with `async_tools={"type": "enabled"}`. When the calls of an agent's script have access to a credential the API accepts for sending results, the script is able to answer a custom tool call on its own. Timing gives a partial check: if the result shows up ahead of yours, you didn't write it. After you have sent yours, matching on the call ID can't establish authorship. The event in question is `user.custom_tool_result`, which doesn't demonstrate approval.